**`toolStats` on a completed `AgentOutput`**

`toolStats` is an optional object on the `"completed"` variant of `AgentOutput`, the result type of the `Agent` (subagent) tool in the TypeScript Agent SDK. When it is present, it holds seven required numbers and one optional number, `frameCount`. Because the whole object can be absent, code should check for it before reading any member.

```typescript
toolStats?: {
  readCount: number;
  searchCount: number;
  bashCount: number;
  editFileCount: number;
  linesAdded: number;
  linesRemoved: number;
  otherToolCount: number;
  frameCount?: number;
};
```